A team whose app is on a current-generation Claude model with a tuned prompt, and which only wants to shave cost, can begin its eval-driven search where it stands. It lowers effort step by step from today's setting. One addition is mandatory: a single run of the model one tier higher at low effort, since that pairing may be cheaper and better. This situation is called steady-state tuning, a defensible case for entering the search from the bottom.